# How to Build an "Open in Claude Code" Link for Claude Desktop

An internal tool, such as a dashboard that lists failing tests, can give each entry a button that opens Claude Code inside Claude Desktop on macOS, Windows, or Linux. The button points at a `claude://` deep link, a URL that Claude Desktop handles.

**1. Begin with the base link.** `claude://code/new` opens Claude Code in Claude Desktop and prefills the composer, the box where the request is typed, from the link's parameters. All of its parameters are optional.

**2. Add the request text.** Put the URL-encoded text in `q`. This link also accepts `prompt` as an alias, so the next two URLs prefill the same words:

```
claude://code/new?q=Fix%20the%20failing%20test
claude://code/new?prompt=Fix%20the%20failing%20test
```

**3. Name the working directory.** The `folder` parameter takes an absolute path, also URL-encoded. The path `/Users/me/repo` produces this complete link:

```
claude://code/new?q=Fix%20the%20failing%20test&folder=%2FUsers%2Fme%2Frepo
```

Supply a single folder. For Claude Code links, only the first `folder` value is applied today.

**4. Tell users to expect a confirmation.** Claude Desktop regards a folder that arrives through a link as untrusted. It shows a confirmation dialog every time before adopting that folder as the working directory, and having trusted the folder on an earlier occasion does not skip the dialog. A short hint near the button, such as "Claude Desktop will ask you to confirm the folder," prepares people for that step.